**Q: I run Claude Code from inside my IDE and Remote Control just ended by itself. I never typed /logout in a terminal. What happened?**

When the Claude desktop app or an IDE hosts a Claude Code session, the login token comes from that host app rather than from `/login`. If claude.ai rejects the token, Claude Code asks the app for a replacement. Two answers from the app end the Remote Control session: it is signed out, or it is now signed in to a different Claude account. Claude Code then sends the app a line that starts with `Remote Control stopped`. Your local session keeps running, only without Remote Control. Check which account the IDE or desktop app is signed in to.